Partway through finding a cat picture, `claude-opus-5-6` might reply with a sentence about opening the web browser, followed by a click request and a screenshot request. In the Claude API, each request arrives as its own `tool_use` block, named after the specific action (`left_click`, `screenshot`), and both blocks are labeled `"toolset_name": "computer"`. These named actions are the member tools of `computer_toolset_20260801`, the computer use toolset. A response of this kind can hold one block or several, and its `stop_reason` is `tool_use`.